An organization on Claude Models on Google Cloud (Anthropic managed) or Claude Platform on AWS can reach a monthly spend cap even though the Claude Console seems to imply it has none. The Start, Build and Scale caps apply on these two platforms, with platform-specific handling of things such as counting spend and raising the cap. The confusion comes from the Console, which shows all such organizations as **Custom tier** regardless of their actual usage tier.